**Five reviewers, five scoring styles**

At quarterly review, design operations lead Rafael finds that one designer rates competitor problems from 1 to 5, a PM uses high, medium and low, and another person skipped the team's custom criteria entirely. The results can't be lined up.

Sharing a custom skill in Claude Cowork solves the mismatch. Rafael has already run a competitive audit, told Claude his rules, and saved the task as a skill named `/heuristic-audit`. That skill carries the team's rubric, its severity scale and its steal/avoid framing, meaning the closing lists of competitor patterns worth stealing and patterns to avoid. He shares `/heuristic-audit` with his teammates, so every designer and PM scores competitors the same way and the quarterly review compares like with like.